`-workspace-claim-size` sets the size of each session's `/workspace` claim when `cma-dispatcher`, the Kubernetes dispatcher for Claude Managed Agents, runs on the direct path (`-claim-mode direct`). The default is `10Gi`. A value of `0` backs `/workspace` with an emptyDir instead, and a suspend discards it. `-workspace-storage-class`, also for the direct path, names the StorageClass of that claim; it is empty by default, which means the cluster default.